**Agent Skills**

Agent Skills are packages of task-specific instructions and files that Claude loads when they are relevant. Anthropic supplies pre-built skills, including `pptx`, `xlsx`, `pdf` and `docx`. On the Claude Messages API, a request names a skill by its ID in the `container` parameter, for example `{"type": "anthropic", "skill_id": "xlsx", "version": "latest"}`, and also includes the code execution tool, through which the skill executes.